A digital health company's developers have built on the Claude API under a Business Associate Agreement (BAA) signed in mid-2025. Now the care coordination team wants to use patient data in Claude on an Enterprise plan, and the CTO assumes the existing paperwork stretches that far.

The signing date decides it. A BAA signed for Claude API usage before December 2, 2025 covers API usage only and does not extend to the HIPAA-ready Enterprise plan, the version of Claude Enterprise for processing protected health information (PHI). To add that plan, the company needs to sign a new BAA with its Anthropic account team. BAAs signed after December 2, 2025 can cover both API usage and the Enterprise plan under a single agreement.